**`is_private` and `deleted_at` in List projects**

`is_private` and `deleted_at` appear on each project from the Compliance API's `GET /v1/compliance/apps/projects`. When `is_private` is false, the project is visible to all organization members; when it is true, only the creator and specified collaborators have access. `deleted_at` gives the timestamp at which an end user deleted the project and is null otherwise. For remote-session projects (`is_coordinated` true), `is_private` is always true and `deleted_at` is always null.